**Which Python SDK release covers deployments, webhooks or multiagents in Managed Agents**

For Claude Managed Agents work in Python, deployments and credentials supplied as environment variables became available in the Anthropic Python SDK on 2026-06-09, through version 0.109.0. Webhooks, vault validation, outcomes and multiagents had been supported for about a month by then, having shipped on 2026-05-06 in version 0.100.0.